Claude Mythos Preview supports data residency, meaning the `inference_geo` control for where inference runs, on the Claude API. It is listed there for both the Messages API and Managed Agents. The model does not appear among the data residency models for Claude Platform on AWS or for Claude Models on Google Cloud (Anthropic managed), so the Claude API is its only listed platform for this feature.